**`POST /data_sources` and `PATCH /data_sources/{id}`**

`POST /data_sources` adds another data source to an existing Notion database. A data source is the object within a database that owns a schema and rows. The body shown by the notion-api skill in anthropics/claude-tag-plugins is:

```
{parent:{database_id}, title?, properties}
```

`PATCH /data_sources/{id}` updates a data source's schema (`properties`), its `title` or its trash status. Setting a property to `null` in that update deletes the property.